**Getting a dismissed side answer back in Claude Code**

Closing the side question overlay in the Claude Code terminal doesn't force you to ask again. You can reopen it on the latest exchange, and there you'll also see a dimmed list of the five most recent earlier questions above the answer, plus a number telling you how many older ones exist. The way back in is to enter the `/btw` command with nothing after it.